A `limited` cloud sandbox in Claude Managed Agents (beta, header `managed-agents-2026-04-01`) is subject to restrictions on the Claude API: when code inside the sandbox calls the API, some of those calls are rejected. The restrictions are not yet fully visible in practice. Until December 14, 2026, the Claude API continues to accept many of the calls listed as failing from limited sandboxes. Developers whose sandbox code calls the Claude API should move the affected calls out ahead of that date.